**Questions and Answers: Conversational Projects in Claude Quickstarts**

*Which Claude Quickstarts project deals with customer support?*
The Customer Support Agent does. It shows how to create an AI-assisted support system that has access to a knowledge base, drawing on Claude's abilities in natural language understanding and generation.

*Two projects involve finance. How do they differ?*
The Financial Data Analyst pairs Claude with interactive data visualization so that financial data can be analyzed via chat. The quickstart named Managed Agents with CopilotKit and AG-UI is a personal finance assistant chat app. It is built on a Claude Managed Agent, and CopilotKit renders it.

*What does the CopilotKit project teach?*
It demonstrates three things: bridging a managed-agent session to the AG-UI protocol, streaming replies token by token with event deltas, and rendering the agent's tool calls inside the chat as interactive generative UI components.

*Is there another chat app built on Claude Managed Agents?*
Yes. Managed Agents: Chat SDK is a browser chat app that combines Claude Managed Agents with Vercel's Chat SDK. Every conversation is paired with a persistent Managed Agents session. The agent is a research analyst that uses web search and streams its brief token by token.

*How do those two apps present tool calls?*
The Chat SDK app shows them in a live feed while the brief streams. The CopilotKit app turns them into interactive components in the chat.

*Is the Chat SDK app limited to the browser?*
No. Swapping the Chat SDK adapter lets the same handler run on Slack, Teams, Discord, Telegram or WhatsApp.